An organization that wants to update an old COBOL application without losing the business logic built into it over decades can rehost it on new infrastructure, refactor it, rewrite it in a modern language such as Java, or replace the whole system. What has held such projects back in the past is expense, because no step costs more than figuring out what the code does. Anthropic's article on the subject calls this process of updating while preserving the logic COBOL modernization.